claude.ai connectors, the MCP servers added in claude.ai, load in Claude Code only under a claude.ai subscription login. An earlier `/login` doesn't help in any of these situations:

* `ANTHROPIC_API_KEY`, `ANTHROPIC_AUTH_TOKEN`, or `apiKeyHelper` is active
* A third-party provider, such as Amazon Bedrock or Google Cloud's Agent Platform, is active
* The credential comes from `ANTHROPIC_PROFILE`, the federation variables, or an active Anthropic profile
* `CLAUDE_CODE_OAUTH_TOKEN` contains a token produced by `claude setup-token`